**Q: How do I detect "no such session" when deleting or renaming, without parsing error text? TypeScript Agent SDK.**

Check the error's `code`. Version 0.3.352 of the Claude Agent SDK for TypeScript added `code: 'SESSION_NOT_FOUND'` to the errors thrown by `renameSession()`, `tagSession()` and `deleteSession()` when the session was not found.

Inside the `catch` block around any of those three calls, compare the code:

```ts
function isMissingSession(err: unknown): boolean {
  return (err as { code?: string })?.code === 'SESSION_NOT_FOUND';
}
```

Handle the missing-session case when the function returns true, and rethrow anything else. The code was added in 0.3.352, so this check needs that version or a later one.